**Q: I heard Presien didn't have to tell Claude which tool to call at each step. Is that accurate, and how did other models compare?**

A: That is how Presien CEO Mark Richards described it. He said: "With Claude, the adherence to instruction was precise, the generated content was genuinely usable, and it did all of this through our MCP server architecture, knowing which of Presien's tools to call, without explicit instruction." On the alternatives, Richards said, "Other models struggled orchestrating complicated tool calls, or produced output that required significant human rework." These are his observations from Presien's testing on real construction and mining worksite data. Anthropic's case study on Presien names neither the other models nor the Claude version.